**I assumed connector sign-up with Claude was one OAuth exchange, where Claude hands my server the user's identity when it connects. Is that right?**

No, the beta flow has two separate requests, and the second is nested inside the first. The outer one is Claude's request: it goes to your authorization server and asks for access to the person's account on your service. It does not establish who the person is. For that, you send the inner one, your own sign-in request, to `auth.claude.com`, and the person approves it on Claude's approval page. So the requests travel in opposite directions: Claude asks you for account access, and while that is pending, you ask Claude for the person's identity.